**Manage keys**, found under **Tunnels API** in **Organization settings > Tunnels** in claude.ai, is where a Tunnels API key gets revoked. An Owner or Primary Owner of the Claude Enterprise organization does this. If a research preview MCP tunnel was installed with such a key, have it revoked before the migration begins, and again after every later use of a key of this kind. Until revocation, a key used with Helm can be recovered from the cluster, because Helm stores it in its release history Secrets.